**No errors at startup, but my Claude Code hook from the Enterprise Admin Console isn't blocking anything. What am I missing?**

*I've written plenty of hooks before, and I expected a typo to be flagged.*

Some typos are silent. If a name inside a hook is misspelled, for example `onfailure` where Claude Code expects `onFailure`, you get no warning. A misspelled matcher, the pattern that picks which tools the hook runs for, is equally quiet. Check the capitalization of every key and the tool names in the matcher.

Because a clean start doesn't show that the hook works, test it directly: have Claude Code attempt a change that your hook is supposed to block, and confirm that the change is blocked.